**Troubleshooting: problems when testing a Claude skill against an eval**

An eval is a list of the attributes of a good output, each with a line describing a pass. These entries follow the method taught in the Claude Academy course AI Fluency for Scientists (beta).

**Symptom: you marked a line as a pass and Claude marked it as a fail, or the reverse.**
The disagreement means that the line is too vague. Rewrite it. The check depends on having two grades, so score the result yourself before asking Claude, and then send this in the chat where the skill ran:

```
Grade that result against this eval:

[your eval]

Give me pass or fail for each line, with the evidence.
```

**Symptom: you can't tell whether Claude worked from the skill alone.**
Run the test in a new chat so that Claude has only the skill to go on. Check memory as well. If it is on, turn it off for that one chat, and do so before you send your first message. The Help Center explains how.

**Symptom: you have no input ready for the test.**
Claude can supply one. In the new chat, ask it to make up a realistic input for the skill, show that input to you, and then use the skill on it.

**Symptom: the finished eval is sitting in a chat, apart from the skill.**
Save the two together. Ask Claude, in the same chat, to add the final eval at the end of the skill beneath the heading "How to check the result", and then to show you the instructions.